A school-bus routing vendor's script resends the same request whenever an update to Claude's permitted networks returns 409. Sometimes that works, and sometimes it loops without success. The Admin API's IP allowlist endpoint (beta, header `anthropic-beta: admin-ip-allowlist-2026-10-22`) has two different 409 codes.

`ip_allowlist_busy` means that another change to the organization was in progress. Waiting a few seconds and resending is correct.

`ip_allowlist_version_mismatch` means that the `ip_ranges_version` sent doesn't match the stored list. The script must read again, apply its change to the result and send that. In the Python SDK:

```python
client = anthropic.Anthropic()

current = client.beta.organization.ip_allowlist.retrieve()
client.beta.organization.ip_allowlist.update(
    ip_ranges=current.ip_ranges + ["2001:db8::/48"],
    ip_ranges_version=current.ip_ranges_version,
)
```

The version depends only on the ranges. Two identical lists share one version whether the allowlist is on or off, so switching it in settings doesn't alter the value.